More than half of test runs still merged duplicated code even though the prompt included "No drive-by refactors, renames or cleanups". Anthropic saw this with Claude Fable 5.2 when a later line in the same prompt declared the model the owner and long-term maintainer of the code base, with its design left up to the model. A user who owns the repository and wants the smallest possible edits can't rely on a restriction to offset that line. The fix is to leave this ownership sentence out of the prompt.